**Q: I've built a few Python clients before, but I'm new to MCP. When I request a prompt, do the key names in the arguments dict matter, or can I call them anything?**

The names matter. When an MCP (Model Context Protocol) client calls `get_prompt`, the arguments dictionary should contain the keys that the server's prompt function expects, because the server passes them to that function as keyword arguments.

Suppose the server defines this function for its "format" prompt:

```python
def format_document(doc_id: str):
    # The doc_id gets interpolated into the prompt
```

The client's dictionary should then use `doc_id` as its key:

```python
result = await self.session().get_prompt("format", {"doc_id": "plan.md"})
```

The server hands `"plan.md"` to `format_document` as `doc_id`. This mapping from dictionary keys to keyword arguments is what allows dynamic content to be inserted into the prompt template.